**Why an @-mention entry like `my-plugin:reviewer` appears in Claude Code**

When the @-mention typeahead in Claude Code shows a subagent whose name begins with a plugin name and a colon, that entry came from an installed plugin. Nobody had to load it by hand: Claude Code loads such agents on its own, alongside any custom subagents. The prefixed identifier is the scoped name, and an agent delivered this way is known as a plugin subagent.